A foundation officer reviewing a grant asks why pantry software that works well in one state cannot simply be copied to the next. Mid-Ohio Food Collective's experience with its FreshTrak platform explains the difficulty. According to Anthropic's case study, taking FreshTrak to other food banks at scale was the largest of the team's unbuilt ideas. Every food bank is its own organization, and every state has its own regulations for federal food programs like TEFAP and CSFP, so each deployment meant adapting the software by hand. Nick Davis, the Chief Innovation Officer, put it this way: "There's an adage in our world, if you've seen one food bank, you've seen one food bank." He added that, until AI, this made scaling to the next state or location extremely difficult.